**Same prompt, same route**

Two submissions of an identical normalized developer prompt should lead to an identical decision about which Zoom skill handles it. That repeatability is listed among the error handling expectations as "Routing should be deterministic for the same normalized prompt." The expectation belongs to the routing-implementation reference for `zoom-general`, the skill in the partner-built Zoom plugin (anthropics/knowledge-work-plugins) that hands complex queries to specialized skills. The same reference describes the router's output as a deterministic handoff contract.